**Q: My teammate insists that any broken MCP tunnel on Claude Platform is a firewall problem. Is that how Anthropic frames it?**

Connectivity is only one of three categories. Anthropic's troubleshooting guidance for MCP tunnels on Claude Platform (a research preview that requires requesting access) diagnoses routing, TLS and connectivity issues, so an open firewall leaves two kinds of issue unchecked.

Your teammate's theory is still worth testing: a cluster running the Anthropic Helm chart needs outbound access to `api.anthropic.com` on 443 TCP and to the tunnel edge on 7844 TCP and UDP. When an end-to-end request fails, read the logs of both containers and then work through the troubleshooting guidance:

```bash
kubectl -n mcp-tunnel logs deploy/mcp-tunnel -c mcp-proxy
kubectl -n mcp-tunnel logs deploy/mcp-tunnel -c cloudflared
```